**Case study: a museum guide and a domain with an umlaut**

A travel company on Claude Platform on AWS built a museum guide in two parts. A quick-answer feature called the Messages API, and a longer trip planner ran on Claude Managed Agents. The team wanted both parts to read only from museum websites.

The platform allowed the plan. On Claude Platform on AWS, web domain restrictions work through both APIs and with all models, at Available status in the Messages API and Beta status in Managed Agents.

The team had two tools to consider, `web_search` and `web_fetch`, and two fields to choose from. `blocked_domains` shuts out the hosts it names, and `allowed_domains` admits only the hosts it names. An approved set of museums called for `allowed_domains`, set on each tool, since each one carries its own list.

For the trip planner, the team added `managed-agents-2026-04-01`. Beta headers give access to experimental features and new model capabilities before these become part of the standard API, and this was the one header required for domain restrictions. It applies to Managed Agents, so the quick-answer feature needed no listed header for its restriction.

A review of the shared spreadsheet of domains turned up `gemälde.example`. The letter ä is outside ASCII, and a Managed Agents toolset requires ASCII domains in both `allowed_domains` and `blocked_domains`. The Messages API is looser here: it accepts Unicode entries, although it recommends against them. The entry was thus acceptable in the quick-answer requests and unusable as written on the planner's toolset. The team left it out of the toolset lists and added a spreadsheet column that flagged any domain containing a non-ASCII character.